Hail, lightning strikes and tropical cyclones are the three kinds of past weather event that have a dedicated historical tool in a weather plugin on claude.com's Claude marketplace. Past hail is served by `xweather_get_historical_hail`, past lightning by `xweather_get_historical_lightning_strikes`, and earlier cyclones by `xweather_get_historical_tropical_cyclones`. The plugin offering this set of three is Vaisala Xweather.